A freelance designer builds intake forms for clients and cares about how they look and behave. He wants to know if a form plugin for Claude offers anything about branding, layout, styling or logic, beyond writing the questions.

The tool list of the Tally plugin in the Claude marketplace has five entries whose names touch those topics:

```
apply_logic
set_column_layout
extract_brand
inspect_custom_css
update_custom_css
```

CSS is the stylesheet language that controls the appearance of web pages, and two of the tools carry it in their names, one for inspecting and one for updating. By name, `extract_brand` corresponds to his branding question, `set_column_layout` to layout, and `apply_logic` to logic. All five are among the 24 tools on Tally's listing, which carries the tagline "Create beautiful forms."